**Isn't it more efficient to have Claude for M365 restyle my whole 150-slide PowerPoint deck in one request?**

For a large presentation, ask Claude for M365 to change a few slides at a time. Claude sends each step to PowerPoint and waits for it to finish, and a heavy step such as a big slide edit can time out. A deck of 100 to 199 slides falls in the higher-risk band, where narrowing your requests is advised. Under 100 slides works well, and 200 or more is at your own risk. These bands are guides, because the risk rises steadily. In practice, request the new style for slides 1 to 5, let that finish, and continue with the next group.